**`reminder_stripped`, `history_block_stripped` and `block_inserted`**

These three patterns come from the Claude API's preserved thinking prefix check, which verifies that the conversation before a replayed `thinking` block has not changed. They carry the kinds `blocks_removed` or `blocks_inserted`. They describe a per-turn text block, such as a reminder, that was injected into a user turn and removed on the next request, or that was added to an earlier turn after the fact. In code, the usual signs are regex strips of reminder tags and inject-then-strip helpers.